A nurse manager is asked to try an AI assistant, and her first question is how she would check an answer before doing anything with it. Anthropic's Claude healthcare solutions page addresses this under the heading "AI you can trust." Anthropic says there that Claude's answers can be traced back to where they came from, so that a user can verify before acting. For the nurse manager, that means following an answer to its origin and confirming it herself first. Under the same heading, Anthropic states that Claude is built on HIPAA-ready infrastructure, with safety guardrails designed for healthcare. HIPAA is the United States health privacy law. Both statements are Anthropic's own description of Claude for healthcare organizations.